**The eval workspace directory for an Agent Skill**

The workspace directory holds the results of Agent Skills evals (structured evaluations of a skill) and sits alongside the skill directory, as `csv-analyzer-workspace/` sits next to `csv-analyzer/`. Every pass through the full eval loop gets its own `iteration-N/` directory. Within it, each test case has an eval directory containing `with_skill/` and `without_skill/` subdirectories.

```
csv-analyzer/
csv-analyzer-workspace/
└── iteration-1/
    └── eval-top-months-chart/
        ├── with_skill/
        └── without_skill/
```